An essay feedback site built in Go offers two toggles: a quality slider and a "skip the reasoning step" checkbox. Running on Claude Opus 5, most combinations work, but ticking the box with the slider at either of its top two positions gives a 400.

The slider maps to effort, the Claude API's cost-quality control (`Effort` under `OutputConfig` in the Anthropic Go SDK). The checkbox disables thinking, Claude's internal reasoning, by sending this in `anthropic.MessageNewParams`:

```go
Thinking: anthropic.ThinkingConfigParamUnion{OfDisabled: &anthropic.ThinkingConfigDisabledParam{}},
```

Claude Opus 5 accepts `OfDisabled` only when effort is `high` or lower. Pairing it with `xhigh` or `max` returns a 400. The site has two valid fixes: cap effort at `high` whenever the box is ticked, or leave `Thinking` unset at `xhigh` and `max`. On Claude Opus 5 an unset field runs adaptive thinking, where Claude decides how much to reason.